The advisor is a feature of Claude Managed Agents (beta header `managed-agents-2026-04-01`) that lets a mid-tier working model consult a second, more capable model in the middle of a turn. The working model is the one that runs the agent's turns. An advisor removes two costs. The team does not have to pay for its most capable model on every turn, and it does not have to write its own escalation logic, which would mean detecting the hard case, packaging the context, calling a bigger model and splicing the answer back in.